When Claude Platform resources are kept as files, one file may need to point at another, and the tooling has to know what each file defines. Path references handle the first need, while inference of a file's kind handles the second, with files laid out per resource kind. A `claude-lock.json` file is part of the same workflow, which has a documented CI setup too. These behaviors belong to the Anthropic CLI command `ant apply`.